A finance systems analyst has written a plugin that answers travel and expense questions and committed it to `plugins/expense-policy` in a git repository. What he lacks is a file that tells Claude Desktop on 3P (third-party) which plugins the repository offers.

That file makes the repository a plugin marketplace, a catalog of Claude plugins. He creates it as `.claude-plugin/marketplace.json` at the repository's root, in Claude Code's marketplace format:

```json
{
  "name": "acme-internal",
  "owner": { "name": "Acme IT" },
  "plugins": [
    {
      "name": "expense-policy",
      "source": "./plugins/expense-policy",
      "description": "Answers questions about Acme travel and expense policy"
    }
  ]
}
```

The top-level `name` and `owner` describe the marketplace itself. Each item in `plugins` gives a plugin's `name`, a `description`, and a `source`, which here points at the plugin's folder. An administrator then adds the marketplace to the organization's configuration.